An engineer inherits a half-done project at a company that makes a job-description writer for recruiting agencies. The handover note says only "registered with Anthropic, agencies will pay for their own AI." He needs to work out what remains.

The project uses Linked billing, a Claude API beta in which customers pay through their own Claude organization. A finished setup in the Claude Console has five parts he can check:

1. A client ID, which starts with `clid_`.
2. Client authentication, which proves that requests to `auth.claude.com` come from the app.
3. An operator service account, the non-human account that bills linked customers.
4. A default workspace, where requests using a customer's own access token run.
5. A decision on whether to get refresh tokens.

If earlier screens were skipped, the app's page warns about what to set up next.